Claude Code sessions that don't fetch feature flags from Anthropic include those through Amazon Bedrock, Google Cloud's Agent Platform, or Microsoft Foundry, and those with telemetry turned off. When no higher-priority condition such as an environment variable or saved `tui` setting applies, they start in fullscreen rendering (a research preview) if the machine's first Claude Code launch ran v2.1.239 or later. One exception is checked first: once Claude Code has stopped offering its startup dialog about fullscreen on that machine, they start in the classic renderer.